**Writing a test for the path where an admin lifts the limit on a Managed Agents session. What should I call in Python, and what can I assert afterward?**

Call the session update with `budget=None`:

```python
unbudgeted_session = client.beta.sessions.update(session.id, budget=None)
print(unbudgeted_session.budget)  # None
```

Three results are observable in Claude Managed Agents (beta). The returned object's `budget` is `None`. The `session.updated` event that the update produces carries `budget` set to `null`. Any work that the budget had paused resumes without another request from you, although workflow runs paused by an interrupt stay paused.

Create a fresh budgeted session for each test run, because the removal is permanent: that session cannot receive a new budget later. If the admin only needs more room, change `max_list_cost` instead.